A podcast studio's producer keeps a text file of show-notes rules and pastes it into claude.ai after every recording. The studio's developer wants Claude to pick up those rules without the pasting and without building a backend. A custom Agent Skill fits: a directory containing a `SKILL.md` file, with a `name`, a `description` and instructions, which Claude loads when a request matches the description.

On claude.ai, a custom Skill is uploaded as a zip file. Two conditions apply. The account must be on a Pro, Max, Ultra, Team or Enterprise plan, and code execution must be enabled. The developer writes the rules into `SKILL.md`, describes what the Skill does and when Claude should use it, and zips it for upload. This route differs from the Claude API, where custom Skills are uploaded through the `/v1/skills` endpoints.